The review process of anthropics/k12-teacher-skills, the GitHub repository for the agent skills included with Claude for Teachers, applies to every pull request. According to the repository's CONTRIBUTING.md, review from at least one maintainer is required before merging. On timing, the maintainers state a goal: "We aim to provide initial feedback within a week or two."